An allow rule for Claude Desktop has to keep working as the app updates on Windows devices connected to Claude for Government. Administrators get that result by leaving the version unrestricted and by matching on the package family name or the publisher instead of a file path. This guidance covers fleets that enforce application control through AppLocker or through App Control for Business, the product once called Windows Defender Application Control.